"Where could our agent version run into declined requests?" asks the product lead of a travel-itinerary builder. The team calls the Messages API on Microsoft Foundry today and is sketching a version built on Managed Agents.

The relevant behavior is the classifier refusal, in which a safety check on the request or response declines it. Only two platforms list Managed Agents support for classifier refusals, and both mark it as beta: the Claude API itself and Claude Platform on AWS. Amazon Bedrock, Amazon Bedrock (bedrock-runtime), Claude Models on Google Cloud (Anthropic managed and Google managed) and Microsoft Foundry (hosted on Anthropic and hosted on Azure) list only the Messages API.

For the current Foundry product, refusal handling means checking Messages API responses for `stop_reason` set to `refusal`, since the HTTP status is still 200. For the Managed Agents sketch, the refusal plan belongs on the Claude API or Claude Platform on AWS.